`session.updated` is emitted by Claude Managed Agents (beta) when a session update request has changed at least one field. The event is partial: it includes the changed fields and omits the ones that stayed the same. Seeing it does not mean that the new values already govern the agent's work, because updates apply on the next turn.